`--yes` and `--accept-command` are the flags for accepting a plugin entry's `headersHelper` command, which generates HTTP headers for the archive download, when Claude Code's `claude plugin install` or `claude plugin update` runs in a non-interactive shell. `--yes` accepts the command:

```bash
claude plugin install my-plugin@your-marketplace --yes
```

`--accept-command` is narrower. It takes the `sha256` that an earlier `--json` run reported and accepts only the command which that run displayed.